Researchers using a genealogy service want to browse the current notes their agent has saved, without the old backup folder whose name starts with the same letters. At present the app fetches everything and filters strings itself.

The listing call can do the narrowing. In a Claude Managed Agents memory store (public beta, `agent-memory-2026-07-22`), where each memory is a text file with a path, `memories.list` accepts `path_prefix` to scope the listing and `depth` to bound the tree walk. The prefix should end in a slash: `"/notes/"` matches `/notes/a.md` but not `/notes_backup/old.md`. In Python:

```python
for m in client.beta.memory_stores.memories.list(store.id, path_prefix="/notes/"):
    print(m.path)
```

Adding `depth` is useful when the family folders nest deeply and the screen should not walk the whole tree. Entries are either memories or directory-like `memory_prefix` nodes, which carry just a `path`.